**Archiving a Claude environment with AWS credentials**

Someone holding AWS credentials and a workspace ID archives an environment by signing a POST instead of sending a Bearer API key:

```bash
curl https://aws-external-anthropic.$AWS_REGION.api.aws/v1/environments/$ENVIRONMENT_ID/archive \
    -X POST \
    -H 'anthropic-version: 2026-10-21' \
    -H 'anthropic-beta: managed-agents-2026-04-01' \
    --aws-sigv4 "aws:amz:$AWS_REGION:aws-external-anthropic" \
    --user "$AWS_ACCESS_KEY_ID:$AWS_SECRET_ACCESS_KEY" \
    -H "x-amz-security-token: $AWS_SESSION_TOKEN" \
    -H "anthropic-workspace-id: $ANTHROPIC_AWS_WORKSPACE_ID"
```

`$AWS_REGION` appears twice, once in the hostname and once in the SigV4 string `aws:amz:$AWS_REGION:aws-external-anthropic`. The workspace travels in a header. This is the Claude Platform on AWS form of the beta Archive Environment endpoint, after which no new sessions can be created with that environment.